At one fabrication shop, a technician already put the labor rate into the system's environment settings, but not the other rates. The operations director running setup wonders whether she will be asked for it again, and which number counts.

The Claude for Manufacturing plugin has two routes for a commercial rate. One is an `MFG_*` environment variable, which wins when set. The other is a confirmed rate in the `## Plant rates` file at `rates_path`. The plugin's `onboarding` skill tells Claude to check each variable by name first, without printing it. A rate found there is marked "set in environment" and is not asked for. Every other rate is asked during Step 10, once. For this shop, the labor rate comes from the variable, and the director is asked only for the rates that have no variable set.